**We're standardizing on Claude 5-series models. Exact IDs that support offering EFS to customers?**

Ten version 5 models support offering Enterprise Frontier Safeguards (EFS) to customers, the beta feature that puts customers' safety data in a bucket you or they hold:

- **Fable:** `claude-fable-5`, `claude-fable-5-1`, `claude-fable-5-2`
- **Opus:** `claude-opus-5`, `claude-opus-5-5`, `claude-opus-5-6`
- **Sonnet:** `claude-sonnet-5`, `claude-sonnet-5-5`, `claude-sonnet-5-6`
- **Haiku:** `claude-haiku-5-5`

The numbering isn't the same across families. Fable's point versions are `-1` and `-2`, Opus and Sonnet use `-5` and `-6`, and Haiku has a single version 5 entry. A supported model isn't sufficient alone, because your company also needs Anthropic's approval to offer EFS.